Pushing code, commenting on PRs or issues, sending messages and modifying shared infrastructure are operations visible to others. `git push --force`, `git reset --hard` and amending published commits are hard to reverse. Deleting files or branches, dropping database tables and `rm -rf` are destructive. Listing these three categories in a prompt shows Claude Opus 4.6 which actions warrant user confirmation. The prompt should also forbid destructive shortcuts around obstacles, such as discarding unfamiliar files that may be in-progress work or bypassing safety checks with `--no-verify`.